**`BetaMessage`: the return object of the Claude Messages API (beta)**

`BetaMessage` is the object returned by the beta `POST /v1/messages` endpoint. Its `type` field names the object type and is always `"message"` for Messages. Its `id` field is a string that uniquely identifies the object. The format and the length of IDs may change over time, so neither property is fixed. The same object also holds fields such as `content` and `container`.